**Q: One `./start.sh` in the docker-memory quickstart handles several sessions in parallel, correct?**

It doesn't. In Anthropic's claude-quickstarts docker-memory demo, one poller serves one session at a time. The `ant` CLI stops a work item as soon as its `--on-work` script returns, so `on-work.sh` has to stay attached to the session's container until that container exits. To get concurrency, run `./start.sh` in as many terminals, or on as many hosts, as you want concurrent sessions. The self-hosted environment is a queue, and it spreads sessions across the pollers.